**Shorter wait before the first token, same tokens read**

A developer whose Claude assistant is slow to begin replying in long conversations wants lower time to first token. One beta option stops the growing history from being resent for as long as a thread exists. It won't shrink the bill, since the model reads the full conversation either way, and prompt caching through `cache_control` is still needed on each request. The feature is message threads.